**Q: I ranked my customers from the QuickBooks sales-by-customer rows, and one client shows up twice, once with "Total for" in front of the name. What's going on, and does it affect my numbers?**

The business-pulse skill in Anthropic's Small Business plugin describes exactly this. For a customer with sub-customers or jobs, the QuickBooks sales-by-customer summary returns a parent summary row and a separate total row with the identical figure. Any ranking built straight off those rows therefore lists the customer twice: once under its own name and once as "Total for" that name. It does affect your numbers. According to the skill, every concentration figure computed from those rows is overstated.